**Q: Role-based permissions on Claude Enterprise: where do I actually start? Create roles right away?**

Audit your current settings first; creating custom roles is the second step. Open Organization settings > Capabilities and review which features are on or off for the organization. Then go to Organization settings > Members and export or look through the member list. For every member, record the built-in role they hold now: User, Admin, or Owner. With that picture, decide which features each team or department needs. The capabilities review matters because a feature you want to control by group must be enabled at the organization level, and no custom role can grant one that's off there.